**Q: Python Agent SDK warns that my Claude Code version is old. What version does it want, and when did this start?**

Claude Agent SDK for Python 0.1.1 added a minimum version check that validates Claude Code 2.0.0 or later is installed. When it detected an older version, the SDK displayed a warning, intended to help prevent compatibility issues. Installing Claude Code 2.0.0 or higher satisfies that 0.1.1 minimum.

The same 0.1.1 release aligned the `PermissionResult` types, which represent permission results, with the latest control protocol for better type safety and compatibility. If your code uses those types and comes from an earlier release, review it when upgrading.